A pipe bursts on a Sunday in an apartment in Medellín, and the tenant needs someone nearby she can message right away. Zapia, BrainLogic's AI assistant for Latin American consumers, includes local business search for requests like this. A user asks Zapia to find nearby businesses or services. Claude, the model behind Zapia, then draws on a database that BrainLogic maintains, containing millions of WhatsApp numbers for Latin American businesses, and uses it to connect the user directly. Direct messaging fits local habits: Anthropic's case study on Zapia notes that buyers in Latin America commonly message sellers on WhatsApp to ask questions and negotiate purchases.